A consultant at Anthropic's conference is told by a staff member to stop making jokes about another attendee's age. He considers arguing the point and wonders what could actually happen to him and to the money he paid. The Code with Claude Code of Conduct requires anyone asked to stop harassing behavior or a Code of Conduct violation to do so immediately. When a participant engages in unacceptable behavior, organizers may take any action they deem appropriate, up to and including a formal warning, removal from the conference without refund, or notification of and engagement with local law enforcement. Anthropic also reserves the right to remove any attendee, without refund, for violating either the Code of Conduct or the Conference Terms & Conditions. If he were removed on those grounds, he would not get his payment back.